**Out of memory on a whole-genome sarek run. Fix?**

For out-of-memory errors on whole-genome sequencing (WGS) data, the nf-core/sarek 3.7.1 reference in the nextflow-development skill of Anthropic's Bio-Research plugin recommends this setting:

```bash
--max_memory '128.GB'
```

Keep the value in the form shown, in single quotes and with a dot between the number and the unit. Add it to the other options of your `nextflow run nf-core/sarek` command. The 128 GB figure is the reference's troubleshooting recommendation, and it is given specifically for WGS runs.